`enabled` is the boolean inside each `configs` entry that switches a browser toolset member on or off. Members are the operations, such as `navigate`, that Claude can call through the beta browser toolset in the Anthropic Python and TypeScript SDKs. Supply `configs` when you construct the driver, use the member's name as the key, and include only members whose setting you are changing. `MyBrowser` and `backend` below stand for your driver class and its argument.

```python
browser = MyBrowser(backend, configs={"navigate": {"enabled": False}})
```

```typescript
const browser = new MyBrowser(backend, { configs: { navigate: { enabled: false } } });
```